Activity Feed events, the organization-wide activity records that Anthropic's Compliance API serves at `GET /v1/compliance/activities`, follow three rules around the **Compliance API** toggle. During an off period, new activity isn't recorded. Events recorded before the shutoff aren't deleted. When the API is turned on again, recording resumes from that moment, with no way to recover the activity that was missed. Access Transparency events, for enrolled organizations, behave differently: they're still recorded during the off period.